Picking a region for a customer-held Enterprise Frontier Safeguards (EFS) bucket on Amazon S3 follows a fixed order. A repeat Terraform apply uses the region from the previous apply. A first apply uses the region shown in the Claude Console's command. Without such a command, Anthropic recommends `us-east-1`. The chosen value has to be supplied in two places that must match, or a precondition on the bucket resource stops the run before anything is changed. Those two places are the `AWS_REGION` environment variable, which sets the provider's region, and the Terraform variable `region`.